`getTranscriptFromAPI` is the function in the Zoom plugin's Recording & Transcription guide that gets a transcript through the Zoom REST API, as an alternative to the webhook. It sends a GET request with a Bearer token to the meeting's recordings endpoint, finds the `recording_files` entry whose `file_type` is `TRANSCRIPT`, and downloads it with the guide's `downloadTranscript` helper.

```javascript
async function getTranscriptFromAPI(meetingUuid) {
  const encodedUuid = encodeURIComponent(encodeURIComponent(meetingUuid));

  const response = await axios.get(
    `https://api.zoom.us/v2/meetings/${encodedUuid}/recordings`,
    {
      headers: { 'Authorization': `Bearer ${accessToken}` }
    }
  );

  const transcriptFile = response.data.recording_files.find(
    f => f.file_type === 'TRANSCRIPT'
  );

  if (transcriptFile) {
    return await downloadTranscript(transcriptFile, meetingUuid);
  }
}
```